A research group leader sees new lemmas arriving every round and cannot tell whether the proof is getting closer or just busier. The progress test in the siege skill of the math-proof plugin (`/math-proof:siege`) asks the same question. From round ESC_ROUND on, while no complete proof or refutation is in hand, the judge says whether the last two rounds produced progress on the chain, the derivation of the goal from proved results plus one missing statement. Only four things count: a proof of the missing statement; a proof of the [GOAL] claim; a new PROVED result that holds for every object the hypotheses admit and shortens the chain; or replacing the missing statement by a strictly simpler one, not merely a narrower one, with the chain re-derived.